Counting decrypt calls seemed like a cheap way to count readers. A developer of an insurance quote assistant, whose retained Claude data is encrypted with the company's own key, built a script that tallies decryption entries in Cloud Audit Logs and reports the total as "times Anthropic staff read our data."

The number is unreliable. With customer-managed encryption keys (CMEK), the cloud KMS audit log (CloudTrail, Cloud Audit Logs, or Azure Monitor) does record Anthropic's use of the key, but it is not a per-read record. Keys are cached for short periods during operation, so one human read does not necessarily leave a distinct KMS decryption entry.

For a count of human views, the script should read `anthropic_access` events from Access Transparency, Anthropic's record of personnel access in the Compliance API Activity Feed.